The pilot for a restaurant chain's menu-writing assistant is over, and the developer who ran it wants to remove the instruction package he revised several times. He is about to write a loop that clears each revision separately. That loop is unnecessary. For a custom skill managed through the Anthropic Python SDK, the Claude Cookbook custom Skills tutorial (published October 15, 2025) uses a single call, `client.skills.delete(skill_id)`, and removing the skill takes every one of its versions with it.

```python
def delete_skill(client: Anthropic, skill_id: str) -> bool:
    try:
        client.skills.delete(skill_id)
        return True
    except Exception as e:
        print(f"Error deleting skill: {e}")
        return False
```

The same behavior is a reason for care: older versions do not survive the call, so he should confirm the ID first. `client.skills.list(source="custom")` shows each skill's `id` beside its `display_name`.